Where should the glossary go, and do sample queries belong at the top or the bottom? Mei, a technical writer on an analytics team, has her notes ready but no outline for them. The example `SKILL.md` generated by the `data-context-extractor` skill, in the `data` plugin of Anthropic's repository anthropics/knowledge-work-plugins, gives an order she can follow. Written for the fictional company ShopCo on Snowflake, it has seven sections after its frontmatter and title:

```markdown
## SQL Dialect: Snowflake
## Entity Disambiguation
## Business Terminology
## Standard Filters
## Key Metrics
## Knowledge Base Navigation
## Common Query Patterns
```

Syntax notes come first, followed by the meanings of words such as "customer" and the glossary. Filters and metric formulas sit in the middle. The file closes with the table of reference files and then full queries, such as Daily GMV by Channel.